Attaching an encryption key to a workspace with the Anthropic Terraform provider has one prerequisite: grant Anthropic access to the key first. The key is declared as an `anthropic_external_key` resource. The attachment procedure then depends on the platform that your provider block uses, which may be the Claude API, Claude Platform on AWS, or Claude Models on Google Cloud (Anthropic managed). Where the key lives doesn't decide the procedure.